One cell is blank in the write-up for a crop advisory chatbot on the Claude API: testing ended before the developer could switch off the last speed fix and see what it was worth. Paying for another run just to fill the cell is not the answer. The hand-over of a measured latency search, a budgeted comparison of many speed changes on an eval, lists under each result every kept change's share, meaning how seconds, quality and cost per task move when that change alone is removed. Where the search ended before a change was removed, the change's own measured ratio goes in its place, with a label saying that this is what the figure is. Nothing more is billed merely to complete the report. The developer enters the earlier ratio and labels it.